The finance director at a manufacturing firm notices that law firm invoices keep climbing and wonders whether more legal work could stay inside the company. Survey results from GC AI, a platform for in-house legal teams that runs on Claude, speak to that question. A structured survey of more than 100 active GC AI customers found a 14% reduction in outside counsel spend, outside counsel being the external lawyers a company pays, which allowed teams to handle more work internally. The same survey found 21% greater accuracy on legal tasks compared to general-purpose AI tools without legal workflow structuring. Both figures appear in Anthropic's customer case study on GC AI and come from that customer survey.